**Q: Our shop only records lot numbers on the pallet, and sometimes not at all. What happens to the suspect count when Claude for Manufacturing writes up a nonconformance for us?**

The count gets wider. The `ncr-writeup` skill in Anthropic's Claude for Manufacturing plugin treats both situations, no lot number recorded and a lot recorded only at the pallet rather than the part, as incomplete traceability. It widens the suspect scope, the set of parts that might be affected, and sets the field `traceability_complete` to false with the reason attached. The wider scope also persists after the nonconformance report is written. The plugin's downstream skill `root-cause-capa` carries the widened scope forward and never re-narrows it.